**What happens to my MCP role if I go quiet for a while?**

*I may be offline for a few months. Is it the same for Members and Maintainers?*

The rules differ by role under SEP-2148, the Model Context Protocol (MCP) Contributor Ladder created 2026-01-15. A Member who makes no contributions for 3 months may be moved to emeritus status, the standing given to inactive role holders, and returns through a simplified re-familiarization process. For a Maintainer the threshold is 6 months without contributions, and the move to emeritus may follow a review by Core Maintainers. That transition revokes merge rights, and coming back means completing security and governance onboarding again.